A tester is writing a mock server for her team's Claude.ai connector. The real server has not yet adopted the newer way of advertising its login provider, and she needs to know exactly which address will be requested so that the mock answers the right one.

For an MCP (Model Context Protocol) server without Protected Resource Metadata (PRM), Claude.ai's authorization server metadata discovery uses only root-based discovery, according to a draft deprecation announcement in the anthropics/claude-ai-mcp repository, effective January 8, 2026. With the draft's example server at `https://mcp.example.com/v1/mcp`, Claude.ai tries:

```
https://mcp.example.com/.well-known/oauth-authorization-server
```

It no longer tries the path-aware address:

```
https://mcp.example.com/.well-known/oauth-authorization-server/v1/mcp
```

Her mock should serve metadata at the first URL. Metadata placed only at the second would go unread, because the path-aware fallback that requested it has been removed.